A grader finishing its scoring does not always mean the agent has finished its work. In Claude Managed Agents (beta), an outcome session emits `span.outcome_evaluation_end` when grading of an iteration finishes, and a `needs_revision` result sends the agent back to revise. A client that stops reading on that event alone can walk away from a running session. The dependable signal is an idle session that is not waiting on the client, known as the idle-break gate:

```
event.type === 'session.status_idle' && event.stop_reason?.type !== 'requires_action'
```